**`enable_memory` and the shared memory rules**

`enable_memory` is a memory setting of the reference merchant agent in Anthropic's anthropics/commerce-agents repository. It follows the repository's shared rules rather than rules written for the merchant agent alone, and the same is true of the memory write filter, retention, delete and purge. The commerce-merchant-operations skill, part of the commerce-builder plugin for Claude Code, lists these five items and refers the reader to the commerce-trust-safety skill for them.